**Claude Duet keeps working after certain organization features are switched off**

Members may still be using Claude Duet for Mac after an admin has switched off other features for the organization. That is expected when the features in question were Cowork or auto mode, because turning off either one has no effect on Claude Duet. An admin on a Team plan, or an Enterprise plan in the app's private beta, should look at the organization's Claude Duet setting, since that is the one the Mac app follows.